The session "Claude & the self-driving company", part of Code w/ Claude 2026, describes an approach in which Claude holds real authority inside a company. Claude guides three areas in this approach: product roadmaps, project planning and coordination. The same session covers making the company's operations fully legible to Claude through one append-only log of unstructured activity.